Priya has just joined a logistics company, and the platform team's onboarding note reads: "Our model proxy fronts Amazon Bedrock." She has used Claude Code with an LLM gateway before (a proxy an organization runs between Claude Code and the model provider) and wonders whether her usual `ANTHROPIC_BASE_URL` is the right setting.

Because the team named a cloud provider, she uses a provider-specific base URL variable in place of `ANTHROPIC_BASE_URL`:

- Amazon Bedrock: `ANTHROPIC_BEDROCK_BASE_URL`
- Google Cloud's Agent Platform: `ANTHROPIC_VERTEX_BASE_URL`
- Microsoft Foundry: `ANTHROPIC_FOUNDRY_BASE_URL`
- Claude Platform on AWS: `ANTHROPIC_AWS_BASE_URL`

These variables are meant only for gateways whose team specifically named one of those four providers. Priya can also skip them if her gateway verification request already returned JSON. Each one is set together with the rest of that provider's variables.